# Troubleshooting: expected details missing from Compliance API activities

Each entry concerns the feed at `GET /v1/compliance/activities`, which can be narrowed with the `activity_types[]` query parameter:

```
GET /v1/compliance/activities?activity_types[]=claude_insights_report_attribution_viewed
```

**A member opened a Smart Report, but this filter returns nothing for it.** This activity is tied to the attributed rendering, in which usage findings are linked to individual, identified members. The default rendering identifies no member. The event appears when the attributed version is viewed or downloaded, when a listed session is inspected from it, or when an organization admin is shown the members that a recommendation suggests. A page can also hold fewer than `limit` activities, so keep paging until `has_more` is `false`.

**`admission_arm` is absent from an attribution event.** The field is optional and is not set on events that predate it. When it has a value, it tells how the viewer was admitted: `"admin"` for an organization admin, `"delegate"` for a member allowed to run reports on a limited scope, `"share_recipient"` for a member the report was shared with, or `"unspecified"`.

**A feedback event contains no ratings.** That is expected. The `claude_insights_report_feedback_submitted` activity gives the `report_id` of the rated Smart Report and omits both the ratings and the member's written comment. The submitter can be an admin, the delegate who ran the report, or a member it was shared with.

**A file view has no project, artifact or name.** The `claude_file_viewed` activity records that a user viewed a file in Claude.ai. Its `claude_project_id`, `claude_artifact_id` and `filename` fields are optional and nullable. The required identifier is `claude_file_id`, for example "claude_file_01HX...".